**Decision guide: choosing how to receive Claude Managed Agents session events**

A Managed Agents session records what happens in it as events, and an application can receive them in three ways.

| Method | Mechanism | Behavior |
| --- | --- | --- |
| Streaming | `GET /v1/sessions/{id}/events/stream` | Real-time Server-Sent Events (SSE) on a long-lived connection |
| Polling | `GET /v1/sessions/{id}/events` | Paginated list that returns immediately |
| Webhooks | Anthropic POSTs to your HTTPS endpoint | Session state transitions, with IDs only |

**Choose streaming when you need events as they happen.** A chat interface that shows an agent's progress is the typical case. Expect the connection to stay open, because the server sends periodic heartbeats to keep it alive.

**Choose polling when you want to fetch events on your own schedule.** The list endpoint takes two query parameters: `limit`, which defaults to 1000, and `page`. It is an ordinary paginated GET. It is not a long-poll, so it does not hold the request open waiting for new events to arrive.

**Choose webhooks when you want to be told that a session changed state.** You register the webhook in the Console, and Anthropic calls your endpoint, which must use HTTPS. Each payload is HMAC-signed and thin. It carries IDs rather than event content, so a handler that needs details has to fetch them separately.

For streaming or polling from Python, use the SDK methods `client.beta.sessions.events.stream()` and `client.beta.sessions.events.list()` in preference to a raw HTTP loop. Both handle timeouts and retries sensibly, which a hand-written loop has to implement for itself.